Kwame runs eight subagents at once in Claude Code to audit a large monorepo, and he sees only some of them listed. A few vanish after finishing their turn. Separately, a plain click on a link in fullscreen mode no longer opens it. He asks a teammate whether these are bugs.

Both behaviors were introduced on purpose in Claude Code 2.1.181. In the subagent panel, idle subagents auto-hide after 30 seconds, and the list caps at 5 rows with scroll hints. Keyboard hints for the panel now show in the footer. For links, opening a URL in fullscreen mode was changed to require a modifier key: Cmd+click on macOS or Ctrl+click otherwise, matching native terminal behavior. On his MacBook, Kwame holds Cmd while clicking, and he scrolls the panel to reach the rows beyond the first five.